# Intake interview: three new customers for a Bedrock platform offering EFS

A company that serves Claude through Amazon Bedrock signs three end customers for Enterprise Frontier Safeguards (EFS), which keeps retained prompts and responses in customer-controlled storage. Each needs a user profile, identifying them to Anthropic, and a Bedrock project of their own. The onboarding engineer checks all three against the newest eligibility list, as is required for new end customers, and then asks how each one uses the platform.

**Customer A: "We've had a user profile with you for a while, and we're keeping it."** The engineer marks the existing profile as eligible and skips creating one.

**Customer B: "We buy API access from you."** The profile's access type is set to `passthrough`.

**Customer C: "Our staff use Claude, and we also serve it to our own customers."** This calls for two user profiles, since EFS applies only to C's internal use.

Storage is then saved three times, once per project and not on the AWS account:

```bash
aws bedrock put-project-data-retention-storage \
  --project-identifier "$PROJECT_ID" \
  --model-provider anthropic \
  --storage-destination customer_managed \
  --storage-configuration "kmsKeyArn=<key ARN>,s3BucketArn=<bucket ARN>,s3BucketOwner=<ID of the account that owns the bucket>" \
  --region us-east-1
```

The engineer's handoff to the operations team lists two standing tasks. One is to track the approval status of A, B and C. The other is to restore access within 24 hours if a key or bucket becomes unavailable, because after that window the end customers using it can lose access to the models that EFS covers.